The README of commerce-builder, Anthropic's Claude Code plugin in the anthropics/commerce-agents repository, sets a rule of precedence between the plugin and the reference code. It says: "Where this plugin's text and the reference code disagree, the code is right." The plugin's six skills and four commands therefore yield to the repository's reference code on any point of conflict.